**How are the scopes for Zoom's SIP Connected Audio endpoints named?**

They all begin with the prefix `sip_connected_audio:`, followed by an action, a resource and a suffix. In the granular OAuth scopes reference of the partner-built Zoom plugin (anthropics/knowledge-work-plugins), which maps Zoom API endpoints to permission strings, the SIP Connected Audio table covers five resources: `callout_countries`, `internal_numbers`, `settings`, `trunks` and `numbers`. No scope in that table is listed without a suffix. An endpoint has either both an `:admin` and a `:master` form or, in some cases, the `:master` form alone. "List SIP trunks" is an example with both:

```
sip_connected_audio:read:trunks:master
sip_connected_audio:read:trunks:admin
```